A quality engineer sees a quality percentage in the morning report and asks whether reworked parts were counted against it. The daily-production-report skill in the Claude for Manufacturing plugin answers with a line printed under the OEE (overall equipment effectiveness) table on every run.

The line reads "quality = good ÷ (good + scrap)". Only when the export has no rework column does it continue: "no rework column, so first-pass yield could not be applied."

Where her plant's export does carry rework, quality is first-pass yield, and the line says so instead:

```
good ÷ (good + scrap + rework)
```

The skill tells Claude never to print the no-rework caveat against an export that has the column. By reading that one line, she knows which formula produced the figure.